**I already gave the client my environment key. Why pass it again?**

*In my Python webhook handler for a Claude Managed Agents self-hosted worker (beta), setting the key once on the client feels like enough. What does Anthropic's sample do?*

It supplies `ANTHROPIC_ENVIRONMENT_KEY` three times: as `auth_token` on the client, and as `environment_key` on both the poller and `handle_item()`. `ANTHROPIC_ENVIRONMENT_ID` goes to those last two calls as `environment_id`.

```python
environment_key = os.environ["ANTHROPIC_ENVIRONMENT_KEY"]
environment_id = os.environ["ANTHROPIC_ENVIRONMENT_ID"]
client = anthropic.AsyncAnthropic(auth_token=environment_key)


async def run_queued_work() -> None:
    async for work in client.beta.environments.work.poller(
        environment_id=environment_id,
        environment_key=environment_key,
        block_ms=None,
        reclaim_older_than_ms=2000,
        drain=True,
        auto_stop=False,
    ):
        await client.beta.environments.work.worker(workdir="/workspace").handle_item(
            work_id=work.id,
            environment_id=environment_id,
            session_id=work.data.id,
            environment_key=environment_key,
            work_secret=work.secret,
        )
```

Follow that layout, and note that the client argument is named `auth_token`.